`dod-graph.microsoft.us` is the Microsoft Graph host for US Government DoD tenants, while `graph.microsoft.us` serves US Government GCC-High. Both government clouds sign in at the same address, `login.microsoftonline.us`. Tenants on Commercial or on GCC (the standard Government Community Cloud) use the `.com` pair instead: `login.microsoftonline.com` for sign-in and `graph.microsoft.com` for Graph. These pairs are the outbound HTTPS destinations that each member's device must reach for the Claude Desktop Microsoft 365 connector in Claude for Government.